**`sendToHead` and TODO(workshop-1)**

`sendToHead` is a function in `src/lib/orchestrator.ts` of Anthropic's Research Desk workshop app, and it holds the first stub that participants complete, TODO(workshop-1). Its job is to send a chat message to the head of research, the agent the user talks to. The stub is completed by appending one event of the type below to the head's session. The workshop uses it to teach that a Claude Managed Agents conversation is an event log and that messages are events a developer appends.

```
user.message
```